**New to Managed Agents: what's the shell equivalent of typing a prompt to my agent?**

*I have a session ID in `$SID` and expected something like a `--prompt` option.*

You talk to a Managed Agents session by sending it events, and a prompt is an event of type `user.message` whose content holds a text block. In the `ant` CLI:

```sh
ant beta:sessions:events send --session-id "$SID" \
  --event '{type: user.message, content: [{type: text, text: "Summarize X"}]}'
```

Order matters if you plan to watch the reply as it happens. `ant beta:sessions:events stream` delivers only events emitted after the stream opens, so start the stream first and send second. Doing it the other way round can miss the early events.